**Q: Headers for fetching a local session from the Claude Compliance API? Is `x-api-key` mandatory?**

No, `x-api-key` is optional on this endpoint. `GET /v1/compliance/apps/sessions/local/{local_session_id}` takes two string headers: `anthropic-version`, and the optional `x-api-key`. The following curl request authenticates with a Bearer token in the `Authorization` header and sends no `x-api-key` at all:

```bash
curl https://api.anthropic.com/v1/compliance/apps/sessions/local/$LOCAL_SESSION_ID \
    -H 'anthropic-version: 2026-10-21' \
    -H "Authorization: Bearer $ANTHROPIC_COMPLIANCE_API_KEY"
```

Here `$LOCAL_SESSION_ID` holds the ID of the session to retrieve, `$ANTHROPIC_COMPLIANCE_API_KEY` holds your key, and `2026-10-21` is the value sent for `anthropic-version`.